**Each run of our migration agent is expensive, and losing one to truncation really hurts. Is 64,000 a hard ceiling for `max_tokens`?**

No, 64,000 is the recommended value for agentic Claude API work, not a limit. When a single cut-off attempt is costly, as in your case, you can set `max_tokens` higher, as far as the maximum output of the model you're calling. That maximum is listed per model, so look it up before choosing a number. Also check whether the Effort parameter documentation recommends a specific value for that model. With `max_tokens` at 64,000 or above, stream the response. If a run still ends with `stop_reason: "max_tokens"`, treat it as failed rather than retrying at the same cap.